**Three calls, three answers, one message**

Three browser calls in one assistant turn require three answers, and they travel back in a single `user` message of the Messages API. For a click, a line like `Clicked element ref_3.` is enough. For a key press that submits a search and opens a results page, Claude also needs the address the tab has moved to, so that answer adds a `browser_state` block with the new URL. In the browser use tool (`browser_toolset_20260801`), each of these answers is a `tool_result` block that echoes the call's `toolset_name`.